**Where the MCP Inspector's DPoP key goes**

Before a live workshop, Hana plans to project the MCP Inspector's Network log while demonstrating key-bound tokens. She wants to know whether the proof header will show on screen, and what the signing key leaves behind on the borrowed laptop.

DPoP (sender-constrained tokens, an experimental MCP extension, off by default and set per server) uses one key per server. In the Network log, the `DPoP` request header is redacted just like `Authorization`.

The key is stored with the tokens and cleared with them. Its private half goes to the secret store, which is the OS keychain when one is reachable, and never to `oauth.json`. To keep it from being persisted at all, Hana sets:

```
export MCP_INSPECTOR_PERSIST_TOKENS=none
```

That value also means she re-authorizes on every run.